**Q: I'm writing retry logic for the Claude Linked billing token exchange. Which failures can reuse the same authorization code?**

A timeout can: if the exchange timed out, send the same code once more. `invalid_grant` is a different matter. In Claude Platform's Linked billing (beta), that error means one of four things: the redirect URI was wrong, the PKCE code verifier was wrong, the code expired, or the code had already been used. Codes last 5 minutes. A wrong redirect URI or verifier also consumes the code, so correcting the value and resending won't work, and the customer has to go through approval again. Your retry path should resend once after a timeout and should not resend after `invalid_grant`.